# Questions and answers: tools, sandbox and setup in Claude Code 2.1.89 to 2.1.92

**Must a file go through the `Read` tool before it can be edited?**
Not always. Claude Code 2.1.89 changed the `Edit` tool so that it works on files viewed via `Bash` with `sed -n` or `cat`, with no separate `Read` call.

**What if a formatter rewrites a file that was already read?**
The Bash tool issues a warning. Since 2.1.89 it does so when a formatter or linter command modifies previously read files, which prevents stale-edit errors.

**Can the Bash tool run programs that come with a plugin?**
Yes, from 2.1.91. Executables that a plugin ships under `bin/` can be invoked as bare commands.

**Can a deep link carry a prompt of several lines?**
It can as of 2.1.91. Links of the form `claude-cli://open?q=` accept multi-line prompts, and the encoded newline `%0A` is no longer rejected.

**Are unix sockets blocked for sandboxed commands on Linux?**
Version 2.1.92 restored that blocking. The Linux sandbox now includes the `apply-seccomp` helper in the npm build as well as the native build.

**Is there guided setup for Amazon Bedrock?**
An interactive wizard was added in 2.1.92. Select "3rd-party platform" on the login screen to reach it. Its steps cover AWS authentication, configuring the region, verifying credentials and pinning models.